Logging or displaying an advisor's words is the kind of code that needs an update when an application leaves Claude Sonnet 5 or Claude Opus 4.6, 4.7 or 4.8 for Claude Opus 5.6 (`claude-opus-5-6`). Anything that reads the advice text is affected. The cause is encryption, which applies to the advice from all of the advisors that Claude Opus 5.6 can be paired with through the advisor tool, a beta feature.